The `xlsx` skill in the Excel demo of Anthropic's claude-agent-sdk-demos repository has a rule for updating existing templates. Claude is told to study the file it is modifying and to match its format, style and conventions exactly. It must never impose standardized formatting on a file that already has established patterns. Where the template and the skill's own guidelines differ, the template's conventions always win.